**`--allowed-tools` and `--disallowed-tools` in a wrapper**

`--allowed-tools` pre-approves specific tools for Claude Code sessions in self-hosted environments (public beta, Team and Enterprise plans). Append it after `"$@"` in the wrapper script, the executable the runner starts in place of Claude Code:

```bash
#!/bin/bash
exec "$CLAUDE_RUNNER_CLAUDE_BIN" "$@" --allowed-tools "Bash(bazel *) Bash(yarn *) mcp__internal__*"
```

List flags like this one accumulate across occurrences rather than overriding, so your rules apply on top of whatever Anthropic's control plane sends. To narrow permissions instead, append `--disallowed-tools`, which denies tools even when another rule allows them.